Prompt engineering is the toolkit for writing and improving prompts for Claude. It consists of best practices aimed at two things: making clear exactly what the developer is asking for, and making clear how Claude should respond. It can be thought of as the craft of prompt writing, as distinct from prompt evaluation, which measures whether a prompt is effective.